**Q: I have a custom tool in the Claude API that I only want used from Claude's sandboxed code, never as an ordinary tool call. How do I signal that?**

Set the tool's `allowed_callers` array, which restricts who can call it, and leave out `"direct"`:

```json
{
  "allowed_callers": ["code_execution_20260120"]
}
```

The value `"direct"` is what lets the model call a tool directly in a `tool_use` block. Omitting it from the array guides Claude to call the tool only from within code execution, in a `code_execution_20260120` or later sandbox.

Dropping the whole property has a different effect, because the default is then `"direct"`. Also keep `strict: true` off this tool, since a strict user-defined tool can't list a code execution caller.